**If sales forwards me something titled "NDA" that's really full of commercial terms, /triage-nda should mark it RED. Correct?**

Correct. The triage-nda skill in the Legal plugin of Anthropic's knowledge-work-plugins repository tells Claude that if a document is not actually an NDA, it should flag it immediately as RED and recommend full contract review instead. The example the skill gives matches yours: a document labeled as an NDA that contains substantive commercial terms. RED is the skill's classification for significant issues, and its routing is full legal review with an instruction not to sign. The skill's RED criteria describe such a document as one with substantive commercial terms, exclusivity or other obligations beyond confidentiality.